# Troubleshooting plugin creation in claude.ai and the Claude desktop app

A plugin packages skills, commands, and connectors. These entries cover problems around Create with Claude, the option that builds a plugin through a conversation.

**I can't find where to start a plugin.**
On the web, go to claude.ai/customize/plugins/yours, which is the your plugins page, and select **Add**. The desktop app's sidebar varies. It may show **Customize**, which leads to **Plugins**, or it may show **Plugins** instead. Either way, finish by selecting **Add**.

**The Add menu shows neither Create with Claude nor Create a plugin.**
The account doesn't have plugin creation available. Your organization may have turned it off, or your IT department may have done so in its configuration of the desktop app.

**Claude built the plugin, but it isn't on the your plugins page.**
Check whether you saved it. Claude delivers its work as a `.plugin` file, holding the skills and commands it wrote and the connectors you chose, and displays it as a file card in the conversation. Selecting **Save plugin** on that card is the step that adds it to your account and puts it in the list.

**I want to turn the plugin off but see no Disable item.**
Open the plugin from the your plugins page. The page shows either a toggle to turn off or **Disable** in the plugin's menu. Use whichever is present.

**I want the plugin gone, and the menu has no Remove item.**
The label can be **Remove** or **Delete**. Either one deletes the plugin from your account.